A small team runs a recipe-planning app whose backend calls Claude Opus 5.5 through the Claude API. They want to move to Claude Opus 5.6, and their plan so far is to swap the model, send test requests and guess at the differences from whatever breaks.

Anthropic publishes two pages that address this move directly. "What's new in Claude Opus 5.6" describes the changes from Claude Opus 5.5, which is the model the team runs today: https://platform.claude.com/docs/en/models/opus-5-6/whats-new-opus-5-6

The "Claude Opus 5.6 migration guide" covers what to change in your code: https://platform.claude.com/docs/en/models/opus-5-6/migration-guide

The first page tells the team how the newer model differs, and the second tells them which code edits to make. Prompts are a separate matter. Anthropic's advice is to keep prompts that run on Claude Opus 5.5 and change them only where a behavior described in "Prompting Claude Opus 5.6" appears.